**Open questions in the threat model**

"Open questions" is the fifth and last heading of the threat-model schema in the Claude Cookbook vulnerability detection agent (April 22, 2026, Python Claude Agent SDK). It collects what reading the code cannot settle: the deployment context, which inputs an attacker controls in practice, and the blast radius, meaning how far the damage from a compromise reaches. The list then becomes the agenda for interviewing the application owner, so it is the handoff from the code-only draft to the refined threat model.